Six different jobs are covered by skills in one Claude marketplace listing: recommending Claude Academy material (academy-guide), making generative art with p5.js (algorithmic-art), applying Anthropic's brand colors and typography (brand-guidelines), creating visual art in .png and .pdf documents (canvas-design), serving as a Claude API reference (claude-api), and applying after a substantive answer that a user may act on (discernment-nudge). The plugin that includes all six is Document Skills.